**Logs and updates under the Locked down profile**

The Locked down security profile for Claude Desktop on third-party (3P) moves two jobs to the organization. With this example configuration, meant for air-gapped or maximally restricted environments, Anthropic receives no telemetry or logs from the app and delivers no updates. The organization's own team therefore owns log collection and update distribution. The profile sets `disableEssentialTelemetry`, `disableNonessentialTelemetry` and `disableAutoUpdates` to `true`.